Claude in Chrome is a browser extension that is available to all users on paid Claude plans. Getting started takes two steps: install the extension, then sign in with a Claude account. Pinning the extension to the Chrome toolbar is an optional extra that gives quick access to it. After setup, a user can try workflows such as having Claude scan a Gmail inbox for promotional emails.